**Just deployed the `hello-mcp` sample server to test MCP tunnels. What route do I put in the chart values, and what changes for my real servers later?**

Upstream MCP servers, the ones the tunnel forwards to, are listed under `gateway.config.routes` in the values of the Claude Platform MCP tunnel Helm chart (research preview). The sample server needs one entry:

```yaml
gateway:
  config:
    routes:
      echo: http://hello-mcp:9000
```

For real servers, add an entry each, such as `search: http://search-mcp.internal:8080`, which Claude reaches at `search.<your-tunnel-domain>`. Watch out when a route targets an in-cluster Service: some managed Kubernetes distributions allocate the Service CIDR outside the standard private ranges, and then you may also need `gateway.config.upstream.allowed_ips`. Both points apply with or without programmatic access.